**A token budget for thinking that fails after a model change**

After a switch from Claude Haiku 4.5 to Claude Haiku 5.5, a Messages API request that gives Claude a token budget for thinking starts returning a 400 error. The same failure occurs on Claude Opus 4.7, Opus 4.8, Opus 5 and Sonnet 5. Budgeted thinking works only on Haiku 4.5, Opus 4.5, Mythos Preview, Opus 4.6 and Sonnet 4.6, and it is marked deprecated on the last two. The mode is named extended thinking and is deprecated. It is requested with `thinking: {"type": "enabled"}`, which must include `budget_tokens`.